**Walkthrough: describing a network device for Claude Sonnet 5.6 JSON outputs**

Suppose an operations script asks Claude Sonnet 5.6 to read a maintenance email and return one device record. JSON outputs (`output_config.format`) hold the reply to a schema, and this is the schema the script uses:

```json
{
  "type": "object",
  "properties": {
    "device_id": {"type": "string", "format": "uuid"},
    "host": {"type": "string", "format": "hostname"},
    "address": {"type": "string", "format": "ipv4"},
    "owner": {"$ref": "#/$defs/contact"},
    "rack_label": {"type": ["string", "null"]},
    "role": {"anyOf": [{"type": "string", "enum": ["router", "switch"]}, {"type": "null"}]}
  },
  "required": ["device_id", "host", "address", "owner", "rack_label", "role"],
  "additionalProperties": false,
  "$defs": {
    "contact": {
      "type": "object",
      "properties": {"email": {"type": "string", "format": "email"}},
      "required": ["email"],
      "additionalProperties": false
    }
  }
}
```

Four of the ten supported string formats appear here: `uuid`, `hostname`, `ipv4` and `email`. The remaining six are `ipv6`, `uri`, `date-time`, `date`, `time` and `duration`.

Both objects, the root and `contact`, set `additionalProperties: false`. Every object needs it, and no value other than `false` is supported.

The `owner` field reuses a definition through `$ref` and `$defs`, which is supported along with `enum`, `const`, `anyOf` and `allOf`. The available types are object, array, string, integer, number, boolean and null. A `contact` that pointed back to itself, for example through a `manager` field, would make the schema recursive, and recursive schemas are not supported. Complex array constraints are also unsupported.

Two fields may be empty. On Claude Sonnet 5.6 and Claude Opus 5.6, OpenAPI's `nullable` is not the way to say so. `rack_label` uses the type list `["string", "null"]`. Because `role` has an `enum`, it takes the other form, `anyOf` with `{"type": "null"}`, which is also the form to use next to `const` or `allOf`.